**Acting on one federation issuer from Go**

Given a federation issuer's ID, the Anthropic Go SDK can read it (GET /v1/organizations/federation_issuers/{federation_issuer_id}), change it (POST to that path) or archive it (POST to that path plus `/archive`). A params struct is part of every signature, even for the read: `BetaOrganizationFederationIssuerGetParams`, `BetaOrganizationFederationIssuerUpdateParams` and `BetaOrganizationFederationIssuerArchiveParams` respectively. All three requests yield an `*anthropic.BetaFederationIssuer`. They are the beta methods `Get`, `Update` and `Archive` of `client.Beta.Organization.Federation.Issuers`.

```go
issuer, err := client.Beta.Organization.Federation.Issuers.Get(ctx, federationIssuerID, getParams)
issuer, err = client.Beta.Organization.Federation.Issuers.Update(ctx, federationIssuerID, updateParams)
issuer, err = client.Beta.Organization.Federation.Issuers.Archive(ctx, federationIssuerID, archiveParams)
```